An attached PDF or image can carry identifiable health details, and so can the name given to that file. The same holds for metadata associated with a message, for the prompt sent to Claude, and for the response that Claude returns. These are the typical locations on the Claude API for what HIPAA readiness treats as protected health information, or PHI, a category that includes any health information that is individually identifiable.